Rafael writes software for an agricultural research group whose findings are stored in a vector database, and some of the material the scientists need is on public websites. He wants Claude to draw on both. The Third-Party Integrations category of the Claude Cookbooks, Anthropic's repository of code and guides for building with Claude, addresses this with retrieval augmented generation, meaning that Claude's knowledge is supplemented with external data sources. Two sources are listed. Vector databases are covered with Pinecone in `third_party/Pinecone/rag_using_pinecone.ipynb`, and web pages are covered in `misc/read_web_pages_with_haiku.ipynb`. The same category includes a guide to embeddings with Voyage AI, at `third_party/VoyageAI/how_to_create_embeddings.md`, which Rafael can read to learn how to create embeddings for the group's documents.